Calling the Zoom API on a user's behalf requires the header `Authorization: Bearer {ACCESS_TOKEN}`. The token arrives with `refresh_token` and `expires_in` after the app server POSTs to `/oauth/token`, sending `grant_type=authorization_code`, the `code` from the callback, the `redirect_uri` and an `Authorization: Basic {CLIENT_ID:CLIENT_SECRET}` header. Each user's tokens are then kept in encrypted storage. The Zoom plugin, a partner-built Claude plugin in anthropics/knowledge-work-plugins, lists these as the final steps of User Authorization OAuth.